**The integration and transaction(identifier:) queries**

`integration` and `transaction(identifier:)` are two TRES queries used by the `tres-invoice-bill-matching` skill in the TRES Finance plugin for Claude Code. The `integration` query, filtered on `isErp=true`, checks whether an ERP accounting system such as Xero, QuickBooks Online or NetSuite is connected. The `transaction(identifier:)` query fetches a blockchain transaction by its hash. Step 1 of the skill runs the ERP check in this form:

```graphql
query { integration(first: 50) { results { id integratedApp isErp connectionStatus companyName } } }
```